When spans from one workspace show up at more than one OTLP/HTTP endpoint, the Claude API's routing rule explains it. Two conditions decide delivery: the destination must be enabled, and it must cover the workspace. All destinations meeting both conditions receive that workspace's spans. These targets are called telemetry destinations, and each one belongs to an organization.